A product engineer is building an internal dashboard where hotel managers edit how their Zoom Phone lines respond to callers. Managers type whatever they like into the form, and he is deciding where bad input should be stopped: in his own backend, or by sending it along and seeing what Zoom returns.

The Zoom Plugin, a partner-built Claude plugin in the anthropics/knowledge-work-plugins repository, takes a position in its phone skill reference: "Keep a server-side validator to reject malformed call-handling payloads before API call." The check belongs on his server and runs ahead of requests such as this one:

```
PATCH /phone/extension/{extensionId}/call_handling/settings/{settingType}
```

The advice appears among the reference's drift watchpoints, next to warnings that enum and action values may evolve and that routing field names differ between docs sections and old implementations. The reference separately recommends validating E.164 formatting for external phone numbers.